**Q: `skills = client.skills.list(source="anthropic")` runs fine in Python, but where are the actual Skills in what it returns? And which fields should I show in a dropdown?**

Look in the `.data` attribute of the result. The Claude API's Python SDK puts the listed Agent Skills there, and each item carries an `id` and a `display_name`:

```python
# List Anthropic-managed Skills
skills = client.skills.list(source="anthropic")

for skill in skills.data:
    print(f"{skill.id}: {skill.display_name}")
```

For a dropdown, `display_name` suits the visible label and `id` suits the stored value. With `source="anthropic"`, the loop covers the Anthropic-managed Skills, so you see `pptx`, `xlsx`, `docx`, and `pdf`. The snippet assumes that your imports and `client` setup sit earlier in the script.